To shrink payloads, a courier-dispatch agent strips every field it considers "setup" from follow-up requests. First turns succeed. Second turns return a 400 error with the code `thread_fingerprint_mismatch`.

The agent uses Claude API message threads (beta header `message-threads-2026-08-12`). A create request sends the full conversation, and continue requests send only new messages with this field:

```json
"thread": {"type": "continue", "previous_message_id": "<previous id>"}
```

Leaving `system` and `tools` out of a continue request is correct, because the thread keeps them. The stripping code also removed `fallbacks`, the server-side fallback parameter that lets another model answer. Dropping `fallbacks` from a thread created with it produces this error, and so does adding it to a thread created without it. The fix is to keep `fallbacks` on every continue request of such a thread. Its value can change between requests; only its presence must match the create request.